**Q: The xTiles plugin only exports from Claude, right? Once a project is saved, I can't bring it into a new chat?**

No, the plugin is described as working in the other direction too. According to its listing in the Claude marketplace, the xTiles plugin can "Pull any project back into the chat with its current state." The stated purpose is continuity: the listing says this is "so the next conversation starts where the work left off." That return path complements the plugin's other advertised ability, which is turning a Claude conversation into an xTiles project of next move, decisions, risks and open questions. The listed tools include `xtiles_list_projects`, `xtiles_search_projects` and `xtiles_get_project_content`.